**House style for documenting self-hosted Claude Managed Agents settings on a team wiki**

Wiki entries about server settings follow four conventions.

**1. Give both spellings.** Write the dotted key and, where one exists, its environment variable. A dot marks one level of YAML nesting, so `logging.level` appears in the settings file like this:

```yaml
logging:
  level: warn
```

The variable is `CMA_` followed by the uppercase key, with each dot replaced by two underscores: `CMA_LOGGING__LEVEL`. Most settings have a variable, but not all do.

**2. Copy the placement label.** Anthropic's settings tables mark some rows "File only", meaning that no variable exists, and others "Environment only", meaning that the server won't start with that setting in the file. Repeat the label so that nobody invents a variable or pastes a forbidden key.

**3. Show values in a form that the server accepts.** A duration carries its unit, as in `30s`, `5m` or `1h`. An integer is digits alone, so `500` is acceptable, while `+500`, `0500` and `1_000` are not. A list takes two shapes: a YAML list in the file, and one comma-separated string in a variable.

**4. Cite the startup log when stating what is live.** The file alone can mislead, since a variable beats the file and the file beats the default. When it starts, the server logs each setting that an operator set, plus most defaults, together with the origin of each value:

```text
server.addr=0.0.0.0:8400 (file)
```

Secrets show up there as `***`, so the log can't be used to look up a secret's contents.